A freelance consultant wants to test the Zoom sign-in step once this afternoon, see exactly what comes back, and run nothing on his computer. According to the OAuth guide in the partner-built Zoom plugin from Anthropic's knowledge-work-plugins repository, `webhook.site` is the fastest way to capture the authorization redirect one time, with no local server. He sets a capture address as the redirect URL:

```text
https://webhook.site/your-token
```

The callback arrives as a captured request, and the `code` parameter sits in its query string, next to `state`. The service is not a full OAuth app backend, so he still exchanges the code for tokens himself. The authorization code is sensitive. The guide says to exchange it immediately, to use this method only for short-lived development testing, and to avoid shared or long-lived capture URLs. It is also a weaker fit for repeated development flows and team use.